**Q: `claude-opus-5-5` picks my tools at odd moments over the Claude API. Rename them, rework the schemas, or something else first?**

Start with each tool's `description`. It is by far the most important factor in tool performance, and the more context it gives, the better `claude-opus-5-5` can determine when and how to use the tool. Write at least 3–4 sentences per tool, and go longer when the tool is complex. Use those sentences to cover the tool's purpose, the situations where it should and shouldn't be called, the meaning and effect of each parameter, and any limitations. Other practices help as well, such as service prefixes in names or `input_examples` for complicated inputs, but detailed descriptions take priority.